Warp's improver skill for issue triage runs in Oz, the company's agent orchestration platform, as a scheduled "update triage" agent. An improver skill is an observer agent that reviews human feedback in order to refine a base skill. In Warp's demonstration, the agent authenticated to GitHub, ran a Python script bundled with the skill to pull recent issues carrying feedback, summarized them into a JSON file, and read that file back into context.